A climbing gym's membership agent gets a server error on each tool call. The developer wrote the Compose file by hand, has reread the tool server's code twice, and finally finds this in another container's log:

```
No ingress rules were defined
```

The container is cloudflared, the part of an MCP tunnel stack that connects out to the tunnel edge. (MCP tunnels on Claude Platform are in research preview.) When the caller sees HTTP 500 and cloudflared logs this line, cloudflared has no local target to hand traffic to. The repair takes two additions to the cloudflared service: the flag `--url http://localhost:8080` and the setting `network_mode: "service:mcp-proxy"`. Add both, since together they make up the fix. The gym's tool server code can stay as it is.